There are no headers to set when a Model Context Protocol (MCP) client talks to a server over stdio under specification version 2026-07-28; everything that describes a request rides inside the JSON-RPC body itself. Method name and arguments occupy their usual JSON-RPC positions. To state the protocol version, declare capabilities for that request, or optionally identify itself, the client uses the `_meta.io.modelcontextprotocol/*` fields.